Measuring how a brand shows up in answers generated by AI is the purpose of a Claude marketplace plugin whose tagline reads "Track your brand's visibility across every major AI platform." That plugin is called OpenLens. Anyone looking for it can find its entry at claude.com/marketplace/plugins/openlens, among the listings in the Claude plugin marketplace.